Each invocation of a wedding planner's serverless function performs one browser command and exits. When Claude asks for three vendor-portal steps in a single turn, the function runs the first and drops the others.

Dropping calls fails, because the Messages API rejects the next request unless every `tool_use` block has a result. The browser use tool (`browser_toolset_20260801`) normally lets Claude send a batch: several member calls in one turn, run in order. An executor limited to one call per round trip can switch that off. In the request's `tool_choice` object, set `disable_parallel_tool_use` to `true`.

Claude then returns at most one member call in each turn, so the function always has a single block to run and answer. The cost is more round trips. A click, some typing and an Enter press that could have shared one turn now arrive in separate turns.